**Q: My local MCP server leaves a stale lock file behind when I quit Claude Code. Doesn't it wait for the server to finish cleaning up?**

Only briefly. When Claude Code disconnects a stdio MCP server (a local process), such as at the end of your session, it signals the process, allows a short wait for it to exit, and then forces it to stop. A server that removes lock files or saves state at shutdown has to handle its platform's signal and finish inside that window.

On macOS and Linux, the sequence is `SIGINT`, `SIGTERM` 100 milliseconds later if the process is still running, then `SIGKILL` after 400 more. On Windows, stdin closes first, and the process tree is ended if it's still running 300 milliseconds later.